Which terms govern a Claude login button in your app? Your agreement with Anthropic does, for example the Commercial Terms of Service, together with the Service Specific Terms. The software supplied under them is prerelease, which means an endpoint, a parameter or a behavior you depend on can change during the beta, and production use might not be a fit. The name for this status is Beta Service, and it applies to Sign in with Claude on Claude Platform.